**`store.model_request_retention_days` and servers on earlier releases**

`store.model_request_retention_days` set to `0` turns off and deletes the model-reply records of self-hosted Claude Managed Agents, but a server on an earlier release fails to start with the setting. Roll it out in this sequence:

1. Upgrade every server to the latest release.
2. Set `store.model_request_retention_days` to `0`.
3. Restart your servers.

The first step covers all servers in the deployment, since any one left on an earlier release would hit the startup failure.